**Q: I changed one of our standard triage answers, but Claude Tag still gave the old one in the thread I was testing in. Did the update fail?**

Possibly not. A thread already underway keeps the instructions and skills it started with, so check the changed answer in a fresh Slack thread.

Also confirm that you updated the runbook (the team's settled answers) in the place where it lives:

- If it's a document, edit the document.
- If it's in the **Channel instructions** field on the channel's Configure page, edit the field and save it.
- If it's a skill in a skills repository, merge a pull request there.

The fresh-thread check applies whichever way you shipped the update.